**Q: I planned to page through Asana search results with `offset`, same as any list call, and under the same rate limit. Will that work?**

No, search differs on both counts. According to the asana-api skill's reference in Anthropic's claude-tag-plugins repository, Asana collection GETs page via `limit` (1-100) plus an opaque `offset` taken from `next_page` in the response, but search does not paginate.

Rate limits apply per workspace + token. The skill lists 150/min on free, 1500/min on paid and 60/min for search, plus a cost-based limiter. When a request is limited, Asana returns `429`, and that response carries a `Retry-After` header.